**`signature`: what closes a streamed thinking block**

The `signature` of a `thinking` block arrives in a `signature_delta` when the Claude Messages API streams a response. This delta comes last in the block, after the `thinking_delta` events. The thinking `display` setting makes no difference: you get a `signature_delta` with `"summarized"` and with `"omitted"` alike. Store the `signature` value together with the block it belongs to.